**Q: I want Claude to make small text edits to documents on my MCP server, just swapping one string for another. What would that tool look like?**

A find-and-replace tool needs three string arguments: the document ID, the old text and the new text. With version 1 of the MCP Python SDK:

```python
from mcp.server.fastmcp import FastMCP
from pydantic import Field

mcp = FastMCP("DocumentMCP", log_level="ERROR")
docs = {"plan.md": "The plan outlines the steps for the project's implementation."}

@mcp.tool(
    name="edit_document",
    description="Edit a document by replacing a string in the documents content with a new string."
)
def edit_document(
    doc_id: str = Field(description="Id of the document that will be edited"),
    old_str: str = Field(description="The text to replace. Must match exactly, including whitespace."),
    new_str: str = Field(description="The new text to insert in place of the old text.")
):
    if doc_id not in docs:
        raise ValueError(f"Doc with id {doc_id} not found")

    docs[doc_id] = docs[doc_id].replace(old_str, new_str)
```

The `old_str` description tells Claude that an exact match, whitespace included, is required. A missing document raises `ValueError`. On version 2, the `FastMCP` import fails because the class became `MCPServer`.